`context.addLabel` and `context.starEmail` are the two `ActionContext` methods with which the urgent-support action of the email-agent demo (`anthropics/claude-agent-sdk-demos`) marks mail. The action is a one-click chat operation, and its TypeScript handler loops over the emails it judged urgent. For each one it first applies the label `"URGENT"` and then stars the email, passing `email.message_id` to both calls.

```typescript
for (const email of urgentEmails) {
  await context.addLabel(email.message_id, "URGENT");
  await context.starEmail(email.message_id);
}
```